An accounting assistant runs a month-end reconciliation that takes minutes. Its developer notices that lookups through the MCP connector sometimes sit idle until the reconciliation ends, although they don't depend on it.

The assistant uses async tools on the Claude Messages API. The application answers the slow call with `status: "running"`, and Claude calls the wait tool, declared in `tools`, when it has nothing else to do or say until a result arrives. Normally the application leaves that wait call unanswered until work finishes, and no request is open in that time.

The exception explains the delay. When the response also has a `server_tool_use` or `mcp_tool_use` block with no result, the API runs that call only on the next request. Holding the wait call holds that request too. The loop should check for such a block, answer the wait call without holding it, and send the reconciliation's result once it is ready.